# Glossary: credentials that can succeed a legacy workspace key

On Claude Platform, the location of the code selects the successor to a workspace key. Three options exist, and two of them involve no new Developer API key.

**Developer API key.** A secret created in the Claude Console and sent with each request to Claude. Its **Linked account** setting fixes its type.

**Workspace key.** The legacy type, produced by choosing **Not linked**. It acts as no one and works in the workspace where it was created.

**Workload Identity Federation.** The option for a workload that has an identity provider. With it, the workload needs no long-lived key.

**CLI sign-in.** The option for code that you run on your own computer. You sign in with the CLI in place of creating another key.

**Personal key.** One of two key types for the remaining code, meaning code that isn't a workload with an identity provider and doesn't run on your own computer. It acts as you, with your roles, and it stops working when you leave the organization or are removed from it. Use it for a tool that only you run.

**Service account key.** The other key type for that remaining code, suited to shared or unattended workloads. It acts as a service account and stops working when that account is archived. Ask an organization admin to create it.

**Organization admin.** The person who prepares a service account for the migration. When no suitable account exists, the admin creates one on the Service accounts page in the Claude Console (`platform.claude.com/keys/service-accounts`) and adds it to the workspace.